Years ago, Lucia added a `.netrc` file to the base image so builds could log in to the package server. That image is about to become the base for machines running Claude Code sessions.

A session runs as the self-hosted runner's user. Behind the self-hosted Agent Proxy (public beta), sign-ins that Lucia doesn't want sent through the proxy, such as that `.netrc` entry, must therefore stay off the runner image. If sessions do need the package server's sign-in, she saves it as a credential in a Claude Tag bundle that applies to the runners' sessions.

She also reviews what the runners' identities can do. Neither their cloud identity nor their Kubernetes service account may hold any of the rights ruled out for protecting the Agent Proxy VM and its disk.